A model-specific later date from Anthropic changes the deadline for one task on Claude Platform: separating that model's traffic into a zero data retention (ZDR) workspace and a 30-day-retention workspace. It applies to a vendor whose customers apply to Anthropic for ZDR and that was given such a date; that model's traffic must be separated by then. To run the model with ZDR sooner, the vendor accepts the Platform Zero Data Retention terms. Any other models those terms cover need their traffic separated before acceptance.